**Q: I wrote a really detailed message in `raise ValueError(...)` inside my MCP tool, but Claude doesn't seem to get it. Why?**

Because the message isn't sent. In version 2 of the MCP Python SDK, an ordinary Python exception such as `raise ValueError("...")` sets `isError` to true, so the result is marked as a failure, but your text is left out. Claude can't see the tool's code, so it has to guess what went wrong.

Switch to `ToolError`, which sends the message and also sets `isError` to true. A room booking tool might use it like this:

```python
from mcp.server.mcpserver.exceptions import ToolError

raise ToolError(
    "Rooms can't be booked at 2 a.m. "
    "Use a 24-hour clock, such as 14 for 2 p.m."
)
```